**Briefing: security and compliance in the Launch stage**

*Subject.* Anthropic's Founder's Playbook for building an AI-native startup tells founders in the Launch stage, the phase that follows the MVP, to make security and compliance a product workstream.

*Starting point.* The first move the playbook recommends is an assessment of current status. The founder uses Claude Code to scan the codebase against the specific compliance frameworks and standards that the target market requires. SOC 2, GDPR and HIPAA are given as examples of such frameworks, and the target market determines which ones are scanned against. According to the playbook, the scan surfaces two kinds of findings: vulnerabilities and compliance gaps.

*Use of the findings.* The scan results then go to Claude. Claude's role is to help put the remediation work in priority order and to help design what enterprise buyers will ask for before they sign, namely controls, audit logging and access management.

*Ongoing operation.* The playbook advises against running compliance as a one-time project. Compliance documentation needs to be continually maintained and updated, so the workstream should be built into the development cycle.

*Special case.* For founders who are approaching enterprise contracts or international markets, the playbook identifies the Launch stage as the moment when the Claude Code security scan can help them prepare for an independent security assessment. The role it gives the scan here is preparation for that assessment.